**`read_only_repo_ids_added`**

`read_only_repo_ids_added` is an optional array of numeric GitHub repository IDs within `github_access_changes` on the `ccr_agent_proxy_profile_updated` activity, which the Claude Compliance API returns from `GET /v1/compliance/activities`. It lists repositories that became read-only for a Claude Code agent proxy profile (a named bundle of access policy): the profile can now read them but cannot write to them. At most 100 IDs are included. If the profile could write to one of these repositories before, the same ID also appears in `repo_ids_removed`, unless the access mode was "all".